Before quoting a price for a client library, a consultant needs to know how large the interface for virtual conferences is and where most of the work lies. The Zoom Events API inventory in the partner-built Zoom plugin, found in Anthropic's knowledge-work-plugins repository, gives the counts: 90 endpoint operations across 52 path templates, grouped under 17 tags.

Sessions is the largest tag, with 15 operations. Video On-Demand has 9, Ticket Types has 8 and Reports has 7. Events and Exhibitors have 6 each. Four tags have 5 operations apiece: Event Access, Hubs, Speakers and Tickets. Attendee Actions and Video On-Demand Registrations have 4 each, and Files has 3. The smallest tags, with 2 operations each, are Co Editors, Emails, Registrants and Videos. He can break his estimate down by tag using those figures.